What a chart shows, which period or scope it covers, and where and when its data was obtained each have an assigned place. They belong in the title, the subtitle and a small provenance line called a source caption, in that order. Leaving one out is allowed only as a deliberate choice. The rule comes from the graphing skill in the claude-tag-data-viz plugin, whose chartkit function `finish(ax, title, subtitle, source)` draws this typographic frame.